Velocity for Shopify is a plugin listed in the Claude marketplace. It is used to manage four things in Velocity for a Shopify store: sales reps, teams, customer ownership and commissions. Velocity itself, as the listing describes it, is a Shopify app for B2B brands that sell through sales reps, and the plugin is a way of working with that app from Claude.